**One picture per capture, full screen or enlarged**

A full view of the desktop and an enlarged region of it reach Claude the same way, as exactly one image block. In the computer toolset (beta, Python and TypeScript Claude SDKs), those come from `screenshot` and `zoom`, and both return `BetaScreenshotResult`. A TypeScript driver, the class that operates your desktop, might build it from its own `display` object like this:

```typescript
return { data: await this.display.pngBase64(), mediaType: "image/png" };
```

Pointer coordinates take a different path. Claude reads them as `X={x},Y={y}`, produced from the `BetaComputerCursorPositionResult` that `cursor_position` returns.